**The Logs tag of the Zoom Contact Center API**

Logs is a tag, or group of endpoints, with five operations, all of them GET requests. They list email message history, message history, SMS logs, voice call logs and work item message history. The Zoom plugin in Anthropic's knowledge-work-plugins repository records the paths and operation IDs in that order:

```
GET /contact_center/email/messages       getEmailMessageHistory
GET /contact_center/messaging/messages   getMessageHistory
GET /contact_center/sms                  listSMS
GET /contact_center/voice_calls          listVoiceCall
GET /contact_center/work_item/messages   getWorkItemMessageHistory
```